**Since Bedrock serves the Messages API for Claude, I figured the rest of Anthropic's API surface comes along with it: admin calls, batches, hosted agents. Am I wrong?**

Yes, that assumption fails on Amazon Bedrock's `bedrock-runtime` endpoint. The Messages API is supported, but five other API endpoints aren't: Message Batches, Models, Admin, Compliance, and Usage and Cost. Claude Managed Agents isn't offered there either. Before you move an application to the InvokeModel or Converse APIs, search it for batch submissions, calls to Anthropic's Models endpoint, admin operations, usage or cost queries, and Managed Agents code. None of those will carry over. For any feature outside this list, check the Availability section on the feature's page.